**Port 8400 answers on the Docker host but not from my laptop. I suspect our firewall, since self-hosted Claude Managed Agents accepted remote calls on 0.14.0. Am I on the right track?**

More likely the upgrade explains it. On Docker Compose, releases after 0.14.0 listen on port 8400 only at `127.0.0.1`, the loopback address. Programs on the Docker host can connect, and clients on other machines can't reach the port directly.

To serve remote clients, put a TLS proxy on the Docker host and have them connect through it. Anyone upgrading a Compose deployment from 0.14.0 or earlier should plan for that proxy if clients run on other machines.